**Q: I was handed a Claude API key plus an ID starting with `wrkspc_`. The key goes in an environment variable, fine, but where does the ID go in Java?**

That ID identifies a workspace. If your key is not scoped to one workspace, the Anthropic Java SDK client names the workspace through a header called `anthropic-workspace-id`. Use the builder, so that you can load credentials from the environment and set the header in one chain:

```java
import com.anthropic.client.AnthropicClient;
import com.anthropic.client.okhttp.AnthropicOkHttpClient;

AnthropicClient client = AnthropicOkHttpClient.builder()
    .fromEnv()
    .putHeader("anthropic-workspace-id", "wrkspc_...")
    .build();
```

Put your full ID in place of `wrkspc_...`. Here `.fromEnv()` is a step on the builder, followed by `.putHeader(...)` and `.build()`.